The `if not date_format` check in `get_current_datetime`, an example Python tool function that Claude can call in a Claude API application, ensures that Claude can't pass an empty string as the date format. When the value is empty, it raises `ValueError("date_format cannot be empty")`. This particular error is unlikely to occur. The check is there to demonstrate the pattern of validating inputs and giving Claude helpful error messages.

```python
def get_current_datetime(date_format="%Y-%m-%d %H:%M:%S"):
    if not date_format:
        raise ValueError("date_format cannot be empty")
    return datetime.now().strftime(date_format)
```